**`allowed-tools` and `allowedTools` for skills in Claude Agent SDK sessions**

The `allowed-tools` frontmatter field in a skill's `SKILL.md` file and the `allowedTools` query option (`allowed_tools` in Python) both pre-approve tools for a project or personal skill in Claude Agent SDK sessions. Project skills live in `.claude/skills/` and personal skills in `~/.claude/skills/`. Two exceptions apply. If the organization sets `allowManagedPermissionRulesOnly` in managed settings, Claude Code ignores both mechanisms. Skills synced from claude.ai follow their own frontmatter rules.